# What `baseUrl()` returns in the Claude Java SDK after v2

The Java SDK release that targets Claude API version `2026-10-21`, the major version after v2, uses the name `baseUrl()` on several types. The base URL is the address that the SDK sends requests to, and each type has its own rule about it.

**On `AnthropicBackend`.** The older getter `getBaseUrl()` no longer exists. Its replacement, `baseUrl()`, gives back the identical value, so a rename is the only edit.

**On `FoundryBackend`.** This class loses `getBaseUrl()` as well. Its `baseUrl()` method reports where requests go. When you configured a base URL, that is the one you get, and otherwise you get the URL that the SDK built from the resource. In both cases the string ends in `/anthropic`, which is worth checking in code that compares the value or appends to it.

**On `HttpRequest`.** The return type of `baseUrl()` stays `String`, but the result can no longer be `null`. Three changes to the builder go with that guarantee:

- `baseUrl(String)` has stopped accepting `null`.
- The overload `baseUrl(Optional<String>)` has been removed.
- `build()` throws an `IllegalStateException` when no base URL was set.

Under v2, the third case passed quietly and produced a request whose `baseUrl()` was `null`. Requests created by the SDK itself already carried a base URL, so the exception reaches only the requests that you assemble by hand, for example the input to a unit test of an interceptor.

| Type | v2 | Version for `2026-10-21` |
| --- | --- | --- |
| `AnthropicBackend` | `getBaseUrl()` | `baseUrl()`, same value |
| `FoundryBackend` | `getBaseUrl()` | `baseUrl()`, ends in `/anthropic` |
| `HttpRequest` | `baseUrl()` could be `null` | `baseUrl()` is never `null` |